**We build a product on the Claude API. Once a customer links their org, does everything we send get charged to them automatically, or do we decide?**

You decide, request by request. In Anthropic's linked billing beta, where a product can bill usage to a customer's Claude Platform organization, the product chooses who pays on each request. There is a restriction on that choice: you may bill a customer only for requests that the customer directs. A request that the customer didn't direct can't be put on that customer's bill, even though the link is in place. Builders add `billing_policy` to the requests that the customer pays for.